**How to request higher rate limits on Claude Models on Google Cloud (Anthropic managed)**

Claude Models on Google Cloud (Anthropic managed), the Anthropic-run Claude API reached through a Google Cloud project, takes rate limit increase requests through a form in the Claude Console.

1. Open the Claude Console and go to `platform.claude.com/spending/rate-limits`. The page lists your organization's current limits. Its badge reads **Custom tier** for all organizations on this offering, so don't infer your usage tier from it.
2. Click **Request higher limits** at the top right of the **Rate limits** page.
3. Under **Which models?**, pick the models that need more capacity.
4. Under **Peak tokens per minute**, fill in **Input** and **Output** with your busiest per-minute figures. Daily totals don't belong here. Exclude cache-read tokens from **Input**, since for most models they aren't counted toward input-token limits.
5. Under **What are you building, and why do you need higher limits?**, explain the use case and the reason. The peak numbers from step 4 apply to each model you selected, so if one model needs other values, write them in this field.
6. Under **Expected monthly spend**, enter a whole number of US dollars.
7. Under **Contact email**, give a single address.
8. Click **Send request**.

All fields must be completed, but approximate numbers are acceptable.

Anthropic Support looks at the request and answers at the contact address. The organization is allowed one request per 24 hours, so list every model that needs an increase before you send.